**New to the Claude API here. Can I find out from Java how many tokens my input takes up?**

You can, with the token counting call. The Claude Java SDK has `client.messages().countTokens(...)`, which takes a `MessageCountTokensParams` object. You build it with a model and your messages, then read `.inputTokens()` from the result as a `long`:

```java
import com.anthropic.models.messages.MessageCountTokensParams;

long tokens = client.messages().countTokens(
    MessageCountTokensParams.builder()
        .model("claude-opus-5-6")
        .addUserMessage("Hello")
        .build()
).inputTokens();
```

Watch the parameter class: counting uses `MessageCountTokensParams`, which is separate from the `MessageCreateParams` class that you pass to `client.messages().create(...)`. This example counts the input tokens of a single "Hello" user message for `claude-opus-5-6`.